**The transport layer beneath the `anthropic` Python package**

Every call to the Claude API is an HTTP request, and the Anthropic Python SDK hands that work to an HTTP library. Most programs never touch the library, but its identity matters in two situations: when code passes the SDK an object from an HTTP package, and when an async program has a great many requests running at once.

Take the first situation. Version 1.0 changed the underlying library from `httpx` to `httpx2`. The names are close, but their objects are not interchangeable as far as the SDK is concerned. An `httpx.Client`, a transport or a limits object built from the `httpx` package is either rejected or causes a failure at request time. Code that must import the HTTP library itself should write `import httpx2 as httpx`. For a codebase from the `httpx` era, two aids cover the move to 1.0 or later: the `/claude-api upgrade python` command, and the v1 migration guide, published as `MIGRATION.md` in the GitHub repository anthropics/anthropic-sdk-python.

The second situation concerns `AsyncAnthropic`, the asynchronous client. Left to its defaults it also sends requests through httpx2. For high-concurrency async workloads the SDK offers aiohttp as a substitute backend. Using it takes two actions. The `anthropic[aiohttp]` extra has to be installed, and an instance of `DefaultAioHttpClient` has to be supplied as the `http_client` argument:

```python
from anthropic import AsyncAnthropic, DefaultAioHttpClient

async with AsyncAnthropic(http_client=DefaultAioHttpClient()) as client:
    ...
```

Both names are imported from `anthropic` itself, and requests made on `client` inside the `async with` block travel over aiohttp.